Rafael is a product analyst who has Claude Code build report pages for his colleagues. His latest page, heavy with charts, weighs 20 MiB, and he remembers hitting a lower ceiling the last time he tried to publish something that big.

Claude Code 2.1.348 raised that ceiling. The Artifact tool now publishes pages and files of up to 23 MiB. Before the change there were two lower limits: 16 MiB for pages and text files, and 15 MiB for other files.

His 20 MiB page was over the old 16 MiB limit for pages but fits under the new one. The 23 MiB figure covers pages and files alike, so a non-text file that was once capped at 15 MiB now has the same limit as a page.